An application that keeps its own record of uploads to the Claude Files API can fill it from the upload response. The name is in `filename`, the format in `mime_type`, the size in `size_bytes`, the creation time in `created_at` and the expiration in `expires_at`. The identifier, a value like `file_011CNha8iCJcU1wXNR6q4V8w`, is in `id`. This response is the file object, marked by `"type": "file"`. Because the file was uploaded rather than created by skills or the code execution tool, it shows `"downloadable": false`.